**Two steps left after the response arrives**

Receiving a Messages API response does not yet put a Word report on disk. The Agent Skill built the report inside the code execution container and saved it there, and what comes back is a reference with a file ID. The application pulls that ID out of the response and uses it to fetch the file. In Python, assuming `file_id` was already extracted, `output_path` is the destination and `client` is the SDK client:

```python
file_content = client.files.download(file_id=file_id)
file_content.write_to_file(output_path)
```

The service that handles this download is the Files API.